**If Claude writes the code at Satispay, the engineer is still the one responsible for it, right?**

Right. Satispay's operating rule is explicit: engineers own what lands in the repository. Chief Technology Officer Fabio Rapposelli summed it up in Anthropic's case study by saying, "The model is an accelerator, not an authority." Satispay also added AI proficiency to its engineering performance framework. The case study treats these steps as cultural work that mattered as much as the rollout of Claude Code itself, at a company where more than 75% of the code committed each month was generated with Claude.